A release manager is about to replace an old component with a rewrite that passes every test, and she wants to know what real traffic might still reveal. Wiz's rollout, described in Anthropic's customer story, shows what one team found. Wiz had used Claude Code to migrate the Python PDF library pypdf to Go, and the new library had handled all 500 of engineer Liron Levin's pathological test cases. Levin then deployed it to production with a feature flag. There, 99% of results matched the original Python library. The remaining 1% required debugging against real customer data, and that sensitive data had to remain on-premises. Levin responded by having Claude Code generate diagnostic tools that extracted only structural, non-sensitive information about the problem files, so that only redacted output went back to Claude.